# Flashcards: Claude Platform on AWS in Eight Cards

Cover the back of each card and answer aloud.

**Card 1. Front:** Who runs Claude Platform on AWS, and who runs Amazon Bedrock?
**Back:** Anthropic operates Claude Platform on AWS. Bedrock is partner-operated, with AWS running the service.

**Card 2. Front:** How does the API surface of Claude Platform on AWS relate to the first-party Claude API?
**Back:** It matches, with same-day parity. Some individual features are exceptions.

**Card 3. Front:** What can be said about features and timing on Bedrock?
**Back:** Bedrock offers a feature subset, and its release schedules vary.

**Card 4. Front:** Does one offering replace the other?
**Back:** No. They are separate, and they coexist.

**Card 5. Front:** Which need leads to which offering?
**Back:** Wanting AWS-native IAM (access control) and billing along with full Anthropic API parity leads to Claude Platform on AWS. Wanting Bedrock's own ecosystem leads to Bedrock.

**Card 6. Front:** A config file holds a model ID beginning with `anthropic.`. Which service is it written for?
**Back:** It is written for Amazon Bedrock. Claude Platform on AWS expects the bare first-party string, as in `model="claude-sonnet-5-6"`.

**Card 7. Front:** Name the eight SDK languages with a client for Claude Platform on AWS.
**Back:** They are Python, TypeScript, Go, C#, Java, Ruby, PHP and Rust.

**Card 8. Front:** How does the `ant` command-line tool differ from those SDKs?
**Back:** It has no client to construct. With `AWS_REGION` and `ANTHROPIC_AWS_WORKSPACE_ID` set, its commands reach Claude Platform on AWS, apart from `ant beta:worker`.